Following two or more Zoom meetings at the same time over RTMS, Zoom's live media stream, takes one client object per meeting. Every client carries separate callbacks, such as `onTranscriptData`, and calls `join` with its own meeting's payload. The SDK itself is initialized a single time, before the clients are created. The RTMS SDK quickstart in the partner-built Zoom plugin (anthropics/knowledge-work-plugins) calls this the class-based approach of `@zoom/rtms`, and its one-time setup call is `rtms.Client.initialize()`.

```javascript
import rtms from "@zoom/rtms";

rtms.Client.initialize();          // once
const client1 = new rtms.Client();
const client2 = new rtms.Client();
client1.join(meeting1Payload);
client2.join(meeting2Payload);
```